After two weeks away, a mobile developer wants to pick up a long refactoring conversation in Claude Code. The session is over 40MB, and he remembers that reopening ones of that size was slow.

The command for reopening a session is `/resume`, and two releases improved it for his case. Version 2.1.116 made it significantly faster on large sessions, by up to 67% on 40MB+ sessions according to Anthropic's changelog, and made it handle sessions with many dead-fork entries more efficiently. Version 2.1.117 made `/resume` offer to summarize stale, large sessions before re-reading them.

That summary offer already existed for the `--resume` command-line flag, and 2.1.117 brought the slash command in line with it. On that version he gets the offer from either route.